**How Claude puts an HTML page on a SharePoint site**

Publishing an HTML page to SharePoint from Claude Desktop means saving the file into the site's pages library, which works in version 19.9903.0 or later through the local Microsoft 365 connector. That library may not accept HTML files until the site's owner allows them. Administrators should review existing approvals before devices update: a `toolPolicy` value of `"allow"` that was already in place, whether it names the tool or uses the `"*"` wildcard, then permits publishing with no prompt. The tools involved are `sharepoint_upload_file` and `sharepoint_update_file`.